# Troubleshooting: Expecting 300k Output Tokens from Claude Fable 5.1

**Situation.** A developer wants a 250k-token response from `claude-fable-5-1` and plans to get it by sending the `output-300k-2026-03-24` beta header.

**Why the plan does not hold.** Claude Fable 5.1 has a max output of 128K tokens on the synchronous Messages API. The beta header applies to the Message Batches API, and it permits up to 300k output tokens on these models:

- Claude Opus 5.5, Claude Opus 5, Claude Opus 4.8, Claude Opus 4.7 and Claude Opus 4.6
- Claude Sonnet 5.5, Claude Sonnet 5 and Claude Sonnet 4.6
- Claude Haiku 5.5

Claude Fable 5.1 is absent from that list.

**A common mix-up.** The 1M-token figure for Claude Fable 5.1 is its context window, which is a separate limit from max output. Batching Claude Fable 5.1 requests does help with cost, because the Batch API halves its base rates of $10 per million input tokens and $50 per million output tokens.

**Option 1: stay on Claude Fable 5.1.** Divide the deliverable into parts that each fit within 128K output tokens.

**Option 2: switch to a listed model.** Submit the work through the Message Batches API with the beta header. Claude Haiku 5.5 is one candidate, with prices starting from $0.10 per million input tokens and $0.50 per million output tokens. It has a 1M context window, a 128K synchronous output limit, adaptive thinking (the model decides how much to think), a default `effort` of `medium`, and a June 2026 knowledge cutoff.